**Do the beta headers change when I move Managed Agents calls to AWS or Google Cloud?**

*We fetch session threads from the Claude API today and may switch to a cloud platform. I figured each one would have its own beta flag and version. True?*

For Get Session Thread, the beta call that retrieves one thread of a Managed Agents session, the documented examples use identical values everywhere. The Claude API, Claude Platform on AWS and Google Cloud (Anthropic managed) examples all send this pair:

```bash
-H 'anthropic-version: 2026-10-21' \
-H 'anthropic-beta: managed-agents-2026-04-01'
```

What differs is the URL and the authentication. The Claude API example passes an API key as a bearer token, the AWS example signs the request with SigV4, and the Google Cloud example uses a `gcloud` access token.